**Reaching your own MCP server from agents and from direct API calls**

One developer builds with Managed Agents, while a colleague sends Messages API requests, and each wants to use an MCP server running in the team's Kubernetes cluster. Suppose that server is routed as `echo` and serves at `/mcp`. Either developer can attach it by its tunneled address:

```
https://echo.<your-tunnel-domain>/mcp
```

The Claude Platform feature that exposes an upstream server in this way, for a Managed Agent session or a Messages API request alike, is MCP tunnels. Because it is in research preview, the team has to request access before using it.